Planning next year's staffing, a claims director wants to know how much of a benefits calculation still needs a person's judgment once AI is involved. DXC Technology reports a figure in Anthropic's customer story. With DXC's workers' compensation Smart App, a single-job agent running on Claude, the share of the pre-injury average weekly earnings calculation requiring human judgment has already dropped from 70% to 20%. That calculation averages 52 weeks of gross earnings to set an injured worker's payments. DXC executive Bill Pieroni expects the share to keep shrinking until it eventually "gets whittled to nothing," which is his prediction and not a reported result. The mechanism is a feedback loop, in which review by claims experts further trained the model. Pieroni sees that loop as the point: "Every decision and outcome becomes the signal for the next one."